**Q: I've always assumed that once `sessions.create()` returns in Claude Managed Agents, my container is already up. Correct?**

That assumption is mistaken. Creating a session in Claude Managed Agents resolves the session's resources, such as mounted files and repositories, but it does not itself provision the sandbox. The sandbox is the container where the agent's tools execute, and a session is one run of the agent.

Read a successful `sessions.create()` for what it tells you: resource resolution happened, which is the step where a bad mount would have surfaced. It is not evidence that a sandbox has been provisioned, so avoid writing code that treats the returned session as proof of a running container.